**Generate Diagnostic Report in Claude Desktop on 3P**

**Help → Troubleshooting → Generate Diagnostic Report** helps verify a deployment of Claude Desktop on third-party (3P), the app configured for third-party inference. On any configured device, open it and click **Export to file**. The saved `.zip` contains three files to check:

* `managed-config.txt`: where the configuration was read from and each key's configured or default value, with secret values redacted and anything unparsable listed under `Parse errors`.
* `provider-status.txt`: whether the provider settings are complete and valid.
* `deployment-mode.txt`: whether the app is running in third-party mode.